**Scope of the Claude Tag workspace resource**

`anthropic_beta_claude_tag_slack_workspace` handles the settings of a Slack workspace that has already been set up in Claude Tag, for example one that an organization owner connected. The resource belongs to Anthropic's Terraform provider and calls the Claude Tag API, a beta restricted to Claude Enterprise organizations. Its first apply irreversibly clears stored settings that `settings` omits. Destroying it removes nothing: the workspace and its settings remain.